**Limits of `settingSources: ["user"]` and `[]`**

Setting the Agent SDK's `settingSources` option (`setting_sources` in Python) to `["user"]` or `[]` skips the working directory's settings, hooks, and `.mcp.json` servers. It doesn't keep Claude out of the directory. Claude can still act there, read its files, and be influenced by what they say. When a directory's contents are untrusted, also apply isolation technologies such as a sandbox, container, or VM.